**Why one library submission can have two accepted records**

Two accepted `org_library_submission_resolved` records with the same `library_submission_id` can appear in Anthropic's Compliance API feed, `GET /v1/compliance/activities`. This happens when a skill or plugin was accepted into the organization library before its publication finished: the first record has an empty `published_plugin_version_id`, and the second is written only if publication later completes. When acceptance and publication finish together, a single accepted record exists. The flag that separates these cases is `publish_completed`, which is `false` on the early record and `true` on a record written once publication is done.